Drafting or analysing patent documents, mapping claims to standards, conducting legal research, and finding prior art or infringing products are all tasks that can be handed to Claude with one plugin. The claim comes from the Claude marketplace listing for Solve Intelligence, which presents these as things that users of the plugin can ask Claude to do as part of their patent workflows.